The Create Action URL endpoint of the Claude API can be called with curl at `api.anthropic.com`. The command below creates an enrollment link for the user profile whose ID is in `$USER_PROFILE_ID`, authenticating with the API key in `$ANTHROPIC_API_KEY` as a bearer token.

```bash
curl https://api.anthropic.com/v1/user_profiles/$USER_PROFILE_ID/action_urls \
    -H 'Content-Type: application/json' \
    -H 'anthropic-version: 2026-10-21' \
    -H "Authorization: Bearer $ANTHROPIC_API_KEY" \
    -d '{
          "action": {
            "type": "enroll_end_user"
          }
        }'
```